A memory store in self-hosted Claude Managed Agents keeps only the changes that the session's sandbox has saved, and anything unsaved at the moment of deletion can't be recovered. Delete such a session in this order:

1. Wait until its status isn't `running`, or the server can refuse to archive it.
2. Copy the `/workspace` files you need, since archiving removes the volume.
3. Archive the session.
4. Wait 2 minutes.
5. Delete the session.